**`GET /api/datasources` and datasource lookups in Grafana**

`GET /api/datasources` lists all Grafana datasources and needs datasource read permission. Each entry has `uid`, `name`, `type`, `url` and `isDefault`. The grafana-api skill reference in Anthropic's claude-tag-plugins repository also covers two ways to fetch a single datasource. `GET /api/datasources/uid/{uid}` is the preferred path, while `GET /api/datasources/name/{name}` needs a URL-encoded name and is deprecated.